Sorting a spreadsheet of review findings, an admin at an architecture studio is unsure how to grade two of them. A folder that helps Claude name drawing files reads from `../projects/` and matches very broad filename patterns. It also tells Claude to rename files with bash.

The folder is an Agent Skill, and the enterprise risk tier assessment for Agent Skills rates both findings Medium.

Filesystem access scope covers paths outside the Skill directory, broad glob patterns, and path traversal with `../`. The concern is that the Skill might access unintended data, such as drawings unrelated to the task.

Tool calls cover instructions directing Claude to use bash, file operations or other tools. Here the admin's job is to review what operations are performed. These are the only two Medium indicators; code execution, instruction manipulation, MCP server references, network access patterns and hardcoded credentials are all High.